"Agents and workflows" is the last topic module of the Claude Academy course "Claude with Google Cloud's Vertex AI", placed just before the final assessment. It covers three kinds of workflow in the lessons Parallelization workflows, Chaining workflows and Routing workflows. The remaining lessons are Agents and tools, Environment inspection and Workflows vs agents, with a quiz after them.